No endpoint in Claude Managed Agents (beta) lists a session's dynamic workflow runs, so a client does the bookkeeping itself while reading the event stream. An ID goes into a collection when its run is created and comes out when the run ends. The TypeScript version uses a `Set<string>`:

```typescript
const openRuns = new Set<string>();
for await (const event of stream) {
  switch (event.type) {
    case "workflow_run.created":
      openRuns.add(event.workflow_run_id);
      break;
    case "workflow_run.status_ended":
      openRuns.delete(event.workflow_run_id);
      break;
  }
}
```

Python code does the same with `open_runs.add(...)` and `open_runs.discard(...)`. Leave the ID in place on `workflow_run.error`, because the run is not over at that point.